**Q: Design's done and I'm about to start the very first version of our agent. What do Anthropic's engineers base it on, and what goes into it?**

In Step 06 of their playbook, Anthropic's forward deployed engineering (FDE) team builds what it calls the day zero prototype. The first agent spec is based on two documents: the standard operating procedure (SOP) and the Agent Requirement Document (ARD) produced in discovery. The prototype brings together four core building blocks: the system prompt, the skills that capture how the work is done, the tools the agent uses to reach company systems, and the knowledge it draws on. These same pieces get refined later during hillclimbing, when the agent is improved against its evals.